**The nextflow-development workflow checklist**

The `nextflow-development` skill, part of Anthropic's Bio-Research plugin, organizes an nf-core pipeline run as a checklist numbered from Step 0 to Step 6. Two steps must pass, the environment check and the test profile. Two are marked as needing the user's confirmation: the choice of pipeline and the choice of genome. Step 0 applies only when the data comes from GEO/SRA.

```
- [ ] Step 0: Acquire data (if from GEO/SRA)
- [ ] Step 1: Environment check (MUST pass)
- [ ] Step 2: Select pipeline (confirm with user)
- [ ] Step 3: Run test profile (MUST pass)
- [ ] Step 4: Create samplesheet
- [ ] Step 5: Configure & run (confirm genome with user)
- [ ] Step 6: Verify outputs
```